Planning a three-city conference means comparing venues, caterers and hotels, and an events startup's agent works through every item by itself in one long sequence. Its harness, carried over from an earlier model, can launch helper agents but almost never mentions them.

After a move to Claude Fable 5 on Claude Platform, that design deserves a second look. Those helpers are subagents: separate agents to which the main agent hands pieces of work. Claude Fable 5 dispatches parallel subagents more readily than prior models did, so the harness should use them frequently. The prompt should also state explicitly when delegation is appropriate. The startup might write:

```text
Delegate when subtasks are independent, such as researching venues in different cities. Keep the final budget comparison for yourself.
```